Devon, who writes tooling for a logistics company, planned to download a template from his Model Context Protocol (MCP) server and run a find-and-replace on placeholders inside his client. He wasn't sure where the user's values were supposed to be inserted.

MCP prompts handle that on the server. A prompt is a set of user and assistant messages produced by a prompt function. When the client requests a prompt, the arguments it supplies are passed to that function as keyword arguments, and that is how variables are interpolated. In a Python client, the request looks like this:

```python
result = await self.session().get_prompt(prompt_name, args)
```

Each key in `args` arrives as a keyword argument, so a key of `doc_id` fills the function's `doc_id` parameter. The function then returns formatted messages ready for the AI model.